**Q: I see a `domain` on every tunnel that Terraform lists. What is it for, and what decides which MCP servers go through the tunnel?**

In the `anthropic_beta_tunnels` data source of the Anthropic Terraform provider (`anthropics/anthropic`, in public beta), `domain` is the hostname that Anthropic assigns to the tunnel. It is a read-only String on each entry in `items`.

Routing is tied to that hostname. An MCP server URL is routed through the tunnel when the URL's host is a subdomain of the tunnel's `domain` value. To see the hostnames for your tunnels, output them:

```hcl
data "anthropic_beta_tunnels" "example" {}

output "tunnel_domains" {
  value = data.anthropic_beta_tunnels.example.items[*].domain
}
```